An organization that already operates a gateway for its language model traffic does not have to adopt the Claude apps gateway, Anthropic's self-hosted option, in order to route Claude Code through a gateway. It can put Claude Code behind the product it runs, which falls under the category of other LLM gateways. Clients pick the format with `ANTHROPIC_BASE_URL`, with `ANTHROPIC_BEDROCK_BASE_URL` plus `CLAUDE_CODE_USE_BEDROCK=1`, or with `ANTHROPIC_VERTEX_BASE_URL` plus `CLAUDE_CODE_USE_VERTEX=1`. One limit applies: gateway model discovery, which adds the gateway's models to the `/model` picker, works only with the Anthropic Messages format.